**Briefing: Google Analytics and Rank Tracking Tools in OpenSEO**

**Subject.** OpenSEO is a search engine optimization (SEO) plugin that appears in the Claude marketplace on claude.com under the tagline "SEO made simple." Users can add it to Claude from that listing.

**The listing's argument.** According to the OpenSEO listing, AI gives generic advice when it lacks quality data.

**Google Analytics tools.** Of the 24 tools that the listing shows, nine concern Google Analytics, which makes this the largest group. All nine share the prefix `get_google_analytics_`:

- `get_google_analytics_audience_breakdown`
- `get_google_analytics_ecommerce_performance`
- `get_google_analytics_key_events`
- `get_google_analytics_measurement_health`
- `get_google_analytics_organic_landing_pages`
- `get_google_analytics_organic_overview`
- `get_google_analytics_page_performance`
- `get_google_analytics_site_search`
- `get_google_analytics_traffic_acquisition`

Two of these names contain the word "organic," which in SEO refers to visits from unpaid search results.

**Rank tracking tools.** Rank tracking is the practice of following a site's position in search results for selected keywords. OpenSEO lists three tools for it. The names `create_rank_tracker` and `add_rank_tracking_keywords` refer to making a tracker and adding keywords, and `estimate_rank_tracker_cost` refers to estimating what a tracker costs.

**Projects.** A separate tool is called `create_project`. It and `create_rank_tracker` are the two tools shown in the listing whose names start with `create`.